Halfway through connecting a landscape-design proposal app, a firm owner notices her personal email on the screen instead of the company one. She asks the app's support chat whether she must close everything and start over in another browser.

She can correct it where she is. The screen belongs to Linked billing, the beta feature on the Claude API through which a customer's Claude organization pays for an app's usage. Its approval page uses the Claude account signed in to the browser, displays which account that is, and lets the person switch, so she can move from the personal account to the work account on the page itself. Support should also mention that the page can ask a person who is already signed in to sign in again, so she may see a sign-in prompt during approval.